**A Claude Code plugin that keeps loading after being disabled**

A developer opens `/plugin` in Claude Code, finds a plugin the organization installed, disables it at their own scope, and sees it load anyway. This is expected when an administrator has required the plugin. The organization's policy registered the marketplace and installed the plugin no later than the developer's next session after the policy reached the machine. That policy is managed settings with `extraKnownMarketplaces` and `enabledPlugins`, which take precedence over all other scopes.